The newly created tab and the active tab must be the same tab when your application confirms that it opened one for Claude. With the browser use tool on the Claude API, you show this by marking the new entry active in `tabs` and repeating its identifier in a single state change:

```json
{
  "type": "tool_result",
  "tool_use_id": "toolu_01WvHSbQVV9j5nWGvTmk4vNL",
  "toolset_name": "browser",
  "content": [
    {
      "type": "browser_state",
      "tabs": [
        { "tab_id": "tab-2", "title": "Pricing", "url": "https://example.com/pricing" },
        { "tab_id": "tab-4", "title": "", "url": "about:blank", "active": true }
      ],
      "state_changes": [{ "type": "tab_opened", "tab_id": "tab-4" }]
    }
  ]
}
```

One matching `tab_opened` entry, neither zero nor two, is required in every successful `new_tab` result for `browser_toolset_20260801`.